RUNBOOK.md is a file included with the zoom-meeting-sdk-macos skill, which belongs to the partner-built Zoom plugin in anthropics/knowledge-work-plugins. The skill links to it under the heading "Operations" and describes it as a "5-minute preflight and debugging checklist." It applies to integrations that embed Zoom meetings in native macOS apps with the Zoom Meeting SDK.